Seeing `advisor_redacted_result` in a Claude Messages API response means the beta advisor tool was configured with a consulted model that encrypts its guidance, such as `claude-opus-5-6`. Encryption applies to all advisor models except five. The exceptions, which give the executor model readable `advisor_result` text, are Claude Sonnet 4.6, Claude Sonnet 5, Claude Opus 4.6, Claude Opus 4.7 and Claude Opus 4.8.